The **Auto mode** tab, reached by running `/permissions` in the Claude Code CLI, lists the rules and `environment` entries used by the classifier that reviews tool calls in auto mode. Entries that come from managed settings or from the `--settings` flag appear there as read-only. Every change you make on the tab is saved to one file, your user settings at `~/.claude/settings.json`. The tab exists only in sessions where auto mode is available.